A film post-production studio keeps one claude.ai chat per movie, running for months. Its recap tool downloads the whole chat, throws away everything outside a single shooting day, and then reverses what is left.

The Compliance API's Get chat messages endpoint can do the trimming and the reversing. Its `chat_messages` array is sorted by `created_at`, and the `order` parameter takes `asc` or `desc`. Range bounds `gt`, `gte`, `lt` and `lte` apply to either `created_at` or `updated_at`, written as `created_at.*` and `updated_at.*`. This request returns one day, newest first:

```bash
curl --fail-with-body -sS -G \
  "https://api.anthropic.com/v1/compliance/apps/chats/claude_chat_01H5CWunD7RpVJ5bHa8RCkja/messages" \
  -H "x-api-key: $ANTHROPIC_COMPLIANCE_ACCESS_KEY" \
  -H "anthropic-version: 2026-10-21" \
  --data-urlencode "created_at.gte=2026-04-10T00:00:00Z" \
  --data-urlencode "created_at.lt=2026-04-11T00:00:00Z" \
  --data-urlencode "order=desc"
```

The studio needs a Claude Enterprise organization and a Compliance Access Key with `read:compliance_user_data`.